Updating a codebase by hand is one way to adopt a newer model on Claude Platform on AWS, and handing the job to Claude Code is another. For a move to the newest Opus release, the developer opens the project in Claude Code and types a single instruction, which starts with `/claude-api`:

```text
/claude-api migrate this project to the latest Claude Opus model
```